Required context, when creating custom course materials with Claude, means the files that Claude builds the content from. The instructor uploads photos of handwritten notes or equations, or any relevant existing course materials. In Claude Academy's calculus example, two uploads fill this role: handwritten notes as a JPEG image and a class syllabus as a PDF. Claude then works from these files to write the LaTeX document.